Growing traffic can be met in two ways: by adding replicas (extra running copies of a service) or by raising CPU and memory. To see how a deployment is doing first, a developer can look at logs, metrics and deploy history gathered in a single place. Both the combined view and the two scaling options are features that Railway lists on its page in the Claude Marketplace.